For months, Hannah has kept a private list of annoyances from running Model Context Protocol (MCP) servers at her company. She has no fix to propose and is unsure whether any item deserves a change to the protocol.

An MCP Interest Group (IG) fits her situation. Under SEP-1302, an MCP proposal created on 2025-08-05, the goal of an Interest Group is to facilitate discussion and knowledge-sharing among community members with similar interests around some MCP sub-topic or context. Its focus is on collecting problems, and those problems may or may not be worth solving with SEPs (MCP proposals) or other community artifacts.

Hannah can therefore bring her list to an Interest Group on her topic without a solution attached. SEP-1302 is kept as a Final historical record, and later changes are not reflected in it.